**Q: On long Agent SDK runs the older messages get boiled down to a summary. Can I save the complete conversation before that happens?**

You can, with the `PreCompact` hook. The summarizing you're seeing is compaction: when the conversation approaches the auto-compact window, the Claude Agent SDK replaces older messages with a summary to free space. `PreCompact` is a callback that fires before that compaction, and it is commonly used to archive the full transcript before it is summarized.

The hook receives a `trigger` field whose value is `manual` or `auto`. You can therefore tell an automatic compaction from one you requested by sending `/compact` as a prompt string. `PreCompact` is supported in both the Python and TypeScript SDKs.